**Ending check-ins on a quiet background command**

When a background command in Claude Code goes silent while you are away from the terminal, Claude checks on it, reading the entire context each time. You can end this by stopping the command in `/tasks`. To keep the command alive instead, send Claude a reply, an option that applies if the notice is on screen. No notice appears for check-ins on commands that a subagent runs. Otherwise it reads:

```text
Background command "<description>" is still running
```